**`response.text` as prompt input in the Claude Cookbook web page summarizer**

`response.text` is the body of the page that the Python `requests` library downloads in the Claude Cookbook recipe "Summarizing web page content with Claude Haiku." The recipe passes it into the prompt unprocessed, with no parsing or cleaning step between the download and the Claude API call:

```python
page_content = response.text
prompt = f"<content>{page_content}</content>Please produce a concise summary of the web page content."
```

Given the Wikipedia article on the 96th Academy Awards in this form, Claude Haiku (`claude-haiku-5-5`) returned a concise summary covering the ceremony, its winners and its reception.